**Q: Which Anthropic PHP SDK release added `claude-opus-5`? I'd also like the versions for the models that came shortly before it.**

`claude-opus-5` was added in version 0.40.0 of the Anthropic PHP SDK on 2026-07-24. The sequence from April to July 2026 ran as follows:

- `claude-opus-4-7`: 0.16.0 (2026-04-16)
- `claude-opus-4-8`: 0.25.0 (2026-05-28)
- `claude-mythos-5` and `claude-fable-5`: 0.28.0 (2026-06-09)
- `claude-sonnet-5`: 0.33.0 (2026-06-30)
- `claude-opus-5`: 0.40.0 (2026-07-24)

One deprecation fell within the same period: version 0.26.0, released on 2026-06-05, marked Claude Opus 4.1 as deprecated. Later releases added further models, including `claude-opus-5-5` in 0.51.0 (2026-09-22).